A browser can stand in for the terminal when you work with agents on a self-hosted Claude Managed Agents server. After you sign in through single sign-on, the server's console lets you create agents and start sessions. It also shows an existing session on a page that refreshes while the agent works and accepts messages for the agent. To reach that page, choose **Sessions** in the sidebar and pick the session.